# Worked example: what a bash-only OpenShell rule allows

An NVIDIA OpenShell network policy rule names endpoints and a list of `binaries` that may use them. The openshell-policy project in Anthropic's claude-quickstarts repository tested how far such a list reaches. It ran OpenShell 0.1.2 on Linux x86-64 with Docker Engine 29.9, the supervisor logging `require_binary_identity:true`, and a rule that allowed only `/usr/bin/bash` to reach a host.

| Run | Decision |
|---|---|
| `bash -c 'exec 3<>/dev/tcp/HOST/443'` | `ALLOWED /usr/bin/bash` |
| `bash -c 'curl …; true'` | `ALLOWED /usr/bin/curl … [policy:bash_only]` |
| `bash -c 'sh -c "curl …; true"; true'` | allowed |
| `curl …` | `DENIED /usr/bin/curl` |
| `sh -c 'curl …; true'` | `DENIED /usr/bin/curl` |
| `bash -c 'curl …'`, `bash -c 'exec curl …'` | `DENIED /usr/bin/curl` |

Ancestry explains the results: a process that is not in `binaries` can use the rule's endpoints if any ancestor is listed. Curl is a child of bash in the second row and a grandchild in the third, so both pass. Plain curl and curl under sh have no bash above them.

The last row once misled the project. An earlier version of its ISSUES.md called the behavior resolved in 0.1.2, but `bash -c 'curl …'` execs a lone command rather than forking. Bash was replaced by curl, which left no bash ancestor.

The project classes this behavior as not an issue, and found it on 0.0.116 as well as 0.1.2. Containment proofs, which check that a policy allows nothing beyond its boundary policy, are unaffected because both policies are read the same way. What changes is rule writing: listing a shell or an interpreter covers everything it starts.